**Q: First time wiring up Inference hooks. My server logged the test call, yet claude.ai says "Unparseable response". How is that different from the other failures?**

That message means your AI security server responded, but the body isn't a valid allow or deny verdict, so fix what you return. Three other **Test connection** results in Claude Enterprise Inference hooks point elsewhere:

- **URL rejected:** the URL failed a structural check. Use an `https://` URL on port 443.
- **Timeout:** no verdict came back within the timeout.
- **Non-200 status:** the server answered with some status other than 200. Verdicts must be HTTP 200, and redirects are not followed and count as failures.

After each fix, re-enter any stored header values before retesting, because the test uses the form's current contents.